**Docker Sandboxes and Claude Code**

Docker Sandboxes is a standalone product from Docker. It can run Claude Code in a microVM that has its own Docker daemon. Among the ways to isolate Claude Code it belongs with the virtual machine options, where the session has its own kernel. It is distinct from the sandboxed Bash tool that is built into Claude Code. Docker documents the product at https://docs.docker.com/ai/sandboxes/.